**When a committed skill doesn't load in a self-hosted session**

A skill committed to a repository can be absent from a Claude Code self-hosted session (public beta, Team and Enterprise plans) because of the kind of session it is. The repository's `.mcp.json` will also be unloaded, and its `.claude/settings.json` won't act as project settings, regardless of the starting directory. The way to supply the skill in this case is to put it in your runner image. All three exclusions apply to every repository when the session is a thread in a project.